**Pausing a tool between seasons**

Adaeze does accounting automation and relies on one Claude Code add-on only during quarterly closes. Her habit is to remove it afterward and reinstall it three months later, which she finds tedious.

Claude Code lets her disable the plugin instead. A plugin is a directory of skills, agents, hooks, MCP servers, or other components, and while enabled it takes part in every session: it uses context, runs its servers and fires its hooks. Disabling stops the plugin without uninstalling it. She has two ways to do so. Inside a session, she uses:

```
/plugin
```

From her shell, she uses:

```
claude plugin disable
```

Either way, the plugin remains installed but stopped during the months when she has no closing work.